Immigration questions and situations that might call for an attorney are two areas where the National Domestic Workers Alliance (NDWA) limits what its AI tool says to workers. In the first area, the answers are carefully restricted and people are pointed toward human entities that NDWA trusts. In the second, the tool is kept from offering significant input. Laura Liibbe, who is senior director of product at NDWA, gave Anthropic both examples while describing the guardrails on Ask Aya, the organization's support tool built on Claude.